**Q: I've been reading about insurers adopting AI, and I'm curious what pushed AIG in particular to do it. Was there a specific bottleneck it wanted to fix?**

There was, and AIG identified it in 2023. According to Anthropic's case study on the company, AIG recognized that year that its underwriting process was slowed by manual work: taking in and reviewing data from insurance brokers, clients and third parties, which arrived in many formats. The insurer did not have the resources to review every applicable submission, and it believed those unreviewed submissions were missed opportunities for growth. That led AIG to set out to embed AI at the core of its underwriting business.